A problem with the parameters passed to the code execution tool shows up within the response of a Claude API call that uses programmatic tool calling, the feature that has Claude invoke tools from code and requires `code_execution_20260120` or later. The place to look is the `code_execution_tool_result` error block, and guidance on the fix is found among the errors documented for the code execution tool. That block's `error_code` reads `invalid_tool_input`.